`sessionRetentionHold`, the configuration key for Suspend session deletion in Claude Desktop on third-party clouds, is ignored by version 4.16336.0 and later starting at 12 pm PT on December 17, 2026. Anthropic stated this in the Claude changelog on November 3, 2026. Once the app ignores the key, the retention periods that the admin has configured apply to sessions instead of the hold.